**Special OAuth handling for tunnel connectors**

Special OAuth handling applies to a Claude Enterprise MCP tunnel connector under either of two conditions: the OAuth authorization server sits inside your network, or its source-IP allowlist blocks Anthropic. Meeting one of them means identifying your case before an Owner adds anything in claude.ai. The case is settled by whether the authorization server has a route on the tunnel and, if so, whether split metadata is in use.